Which conversations belong to the spring catalog workspace? A print shop's developer has the ID of that classic Claude Enterprise project and tries to ask for its chats using the project ID alone.

The Compliance API's List chats endpoint needs more: the `project_ids[]` filter requires at least one `user_ids[]` value alongside it. Get the user IDs from List organization users, then send both filters:

```text
GET /v1/compliance/apps/chats?user_ids[]={user_id}&project_ids[]={project_id}
```

Enumerate the organization's users rather than only the designer who created the project, so that colleagues' chats in it are found too. The call needs a Compliance Access Key (`sk-ant-api01-...`) with the `read:compliance_user_data` scope. This listing is also the first step in deleting a classic project, since the API refuses with 409 while chats remain attached.